**Q: Why fuss over exact versions in a scanning sandbox? The agent can install whatever it needs.**

That freedom caused a false finding for one team described in Anthropic's "Using LLMs to secure source code" (May 27, 2026). Its scan flagged a vulnerability that was a byproduct of the agent downloading an older library version than the one deployed. An engineer caught it by reading the transcript. The team now builds Docker containers with dependencies pinned to match production.

Anthropic advises pinning as much as you can: image tags, commit SHAs, dependencies, and build commands, so every run uses the same code in the same environment. It also recommends caching a local copy so the build requires no network, and aiming for a durable container that multiple testing loops can simply load.